**Q: I use both the work version and the regular version of Claude Desktop, and everything lands in one `~/Claude/` folder. How do I give the work one its own spot?**

By default, Claude Desktop on third-party (3P) and standard Claude Desktop both write live artifacts, scheduled tasks, and project files to `~/Claude/`. On a device without the migration to Claude Enterprise turned on, each mode lists only its own.

To give Claude Desktop on 3P a folder of its own, go to **Settings > Desktop app** and click **Change** next to **Storage folder**. The app copies everything in the current folder to the new location, including the other mode's files, and leaves the old folder in place.